**My MCP server runs on the user's machine. Where does the privacy policy go for the Claude Connectors Directory? Can I just upload my MCPB bundle with a link?**

Not as a standalone bundle. The Connectors Directory no longer accepts local servers packaged as MCP Bundles (MCPB), so you distribute a local MCP server through the directory by including it in a plugin.

A local connector has to provide its privacy policy in three ways:

- A "Privacy Policy" section in `README.md`
- A `privacy_policies` array in `manifest.json`, for `manifest_version` 0.2 and later
- HTTPS URLs that point to the privacy policies

Check all three before submitting. A missing or incomplete privacy policy results in immediate rejection.